**When to call Delete User Profile on the Claude API**

`DELETE /v1/user_profiles/{user_profile_id}`, the Claude API's Delete User Profile endpoint, is meant for situations where a user profile should be removed, for example when the end customer closes their account. The order of steps matters. First, the application stops sending the profile's ID, the value prefixed `uprof_`. After that, it issues the delete request for that ID.